The test writer's `system` prompt carries the limits that its tools do not. In a Claude Managed Agents (beta) engineering team this specialist keeps the tools for writing files and running commands, so the prompt forbids edits to non-test code and tells the agent to report code under test that looks wrong. It also fixes what comes back: pass/fail, the relevant output and the paths of added files. As a Python SDK argument:

```python
system="Write focused tests for the behavior you are given, run them with the command you are given, and report pass/fail, the relevant output, and the paths of files you added. Do not edit non-test code; if the code under test looks wrong, report that instead."
```